The Lead Maintainer is the top role on the Model Context Protocol (MCP) contributor ladder set out in SEP-2148, a Process-type Specification Enhancement Proposal created on 2026-01-15 that has reached Final status. Whoever holds it has ultimate authority over MCP's direction and governance. The appointment lasts for life and is reserved for project founders. Unlike Member, Maintainer or Core Maintainer, it has no defined advancement path, and a new person takes it on only through succession when that becomes necessary. As a Final SEP, the text is a historical record of the accepted design and does not reflect later protocol changes.